**Permission policies and workflow runs**

Permission policies in Claude Managed Agents (beta) apply to the tools called by the agents inside a workflow run, the background execution of a program that coordinates many agents. They don't govern the start of the run. Starting has no API call of its own either: the agent reads the work described in a `user.message` and determines whether and when to begin. A developer's influence is the wording of that message or of the system prompt, which can state when a run is appropriate. Runs depend on the `multiagent_20261001` type, absent from Amazon Bedrock.